**Typed `logging.fromat` by accident, I think, and my self-hosted Claude Managed Agents server is down. Can a single typo really do that?**

It can. The server refuses to start when its settings file contains a key that it doesn't know. Read the error, because it points to where the offending key is, then correct the spelling (`logging.format` here) and restart.

To check the names of common keys, open `cma-server.example.yaml` at the top of the release archive, which annotates them.

There is a second case to rule out. If the key is spelled just as Anthropic's self-hosted Claude Managed Agents documentation shows it and the server still rejects it, editing won't help. The fix in that situation is to upgrade the server.